Help-desk software written in Python defines its own message class on top of the Anthropic SDK's, adding a ticket number. After `anthropic` is upgraded to 2.0.0, the class definition raises a `TypeError`.

In Python SDK v1, `anthropic.types.MessageParam` was one `TypedDict`. In v2 it is a union of three role types, and `anthropic.types.beta.BetaMessageParam` is a union of its own three. Subclassing either name raises a `TypeError`, so the help-desk class should inherit from the type for one role, such as `UserMessageParam`.

Calling either name fails with the same error, and a type checker flags the call. A dict replaces it:

```python
# Before
message = MessageParam(role="user", content="Hello")

# After
message: MessageParam = {"role": "user", "content": "Hello"}
```

Annotations like `list[MessageParam]` keep working, and messages already written as dict literals need no edits.